A tester for a pharmacy-shelf label writer follows a tight loop: edit an app setting, click save, and immediately try to connect a test store. Some attempts behave as though the edit never happened, yet the settings screen shows it.

The app uses Linked billing, the Claude Platform beta in which customers pay for Claude usage through their own Claude organization. Settings are saved in the Claude Console, but linking goes through `auth.claude.com`, Anthropic's authorization server, and a saved change can take a few minutes to get there. The fix is to wait a few minutes after the last change before linking a customer.

Scope edits show the delay clearly. A pushed authorization request sent in the few minutes after the app's scopes change can be refused with `invalid_scope`. The tester waits and sends it again.